**Q: My "CLI" is really just a shell script. Do I need to rewrite it in Node or Python to have Claude Code suggest my plugin?**

No rewrite is needed, since a shell script can emit the hint tag itself. Test that `CLAUDECODE` is non-empty and send the line to stderr with `>&2`:

```shell
if [ -n "$CLAUDECODE" ]; then
  printf '%s\n' '<claude-code-hint v="1" type="plugin" value="example-cli@claude-plugins-official" />' >&2
fi
```

Use your plugin's name in the official marketplace instead of `example-cli`; a listing only in `claude-community` isn't eligible. Claude Code sets `CLAUDECODE=1` in commands it runs, and IDE extensions set it in their integrated terminals as well, where the tag would print for a person running the script by hand.